**`anthropic-version` on Get External Key**

The `anthropic-version` header is an optional string on the Claude API's beta Get External Key endpoint, `GET /v1/organizations/external_keys/{external_key_id}`, which retrieves one CMEK external key config by ID. Although the header is optional, the endpoint's curl examples all include it with the value `2026-10-21`. That holds for the direct Claude API, for Claude Platform on AWS and for Google Cloud (Anthropic managed).

```bash
-H 'anthropic-version: 2026-10-21'
```